"AI Fluency for pK–12 educators" is a Claude Academy course, created in partnership with Teach For America, that helps pK–12 educators build their own practical AI fluency. It has 10 lessons and 1 quiz and takes 3 hours. A second course, "AI Fluency for pK-12 Train the Trainer", has 4 lessons, runs 45 minutes, and equips educators with a ready-to-run workshop kit for leading AI fluency training for their colleagues.